Two secrets arrive from the IT lead of a regional theater, and the developer connecting Claude to the costume-inventory service files both under "tunnel password." Months later, nobody recalls which one to keep.

A Claude Enterprise MCP tunnel gives the two tokens separate jobs. The connect token lets a tunnel client connect to the tunnel and receive its requests, and requests fail once it expires. To renew it, an Owner or Primary Owner creates a new one in claude.ai, and the developer replaces the old token with it.

The setup token is for installation work: it lets the tunnel stack's setup component add, view, and revoke the tunnel's certificate authorities (CAs). A running install has no use for it, so an Owner revokes it after setup. The theater keeps and renews the connect token and lets go of the setup token.